Analysts at a retail chain use Claude Desktop with Bedrock, and their cloud administrator, Kwame, keeps pasting tokens into tickets for them. The company already logs in to AWS through a single sign-on portal, and he wants the app pointed at it.

Four string keys arrived for this in Claude Desktop v1.6259.0 (2026-05-05). Their MDM names, used for plist or registry deployment, are `inferenceBedrockSsoStartUrl` (AWS SSO start URL), `inferenceBedrockSsoRegion` (AWS SSO region), `inferenceBedrockSsoAccountId` (AWS SSO account ID) and `inferenceBedrockSsoRoleName` (AWS SSO role name).

In JSON, for a local file or bootstrap remote configuration, the names are shorter and sit under `inference.credential`:

```json
{
  "inference": {
    "credential": {
      "ssoStartUrl": "<string>",
      "ssoRegion": "<string>",
      "ssoAccountId": "<string>",
      "ssoRoleName": "<string>"
    }
  }
}
```

Kwame writes the account ID in quotes, because its type is string even though it looks like a number.